An office manager at a growing architecture practice spends her mornings answering the same questions from new hires about laptops, benefits, and what they should be doing in week two. She is curious how Anthropic handles these questions for its own staff.

In its August 20, 2026 post on Claude Academy, Anthropic said that it supplements live and online instruction with Claude-powered tools for all employees. One example it named is Claude Tag. The tools are meant to give employees instant answers to virtually any question related to the company, their job, or their specific onboarding plan. Anthropic also runs Claude-moderated Slack channels for three areas: IT, legal, and benefits. The company's stated purpose for those channels is to let people focus on what matters most.